**Permission rules and a mod's own tool calls**

Permission rules in Claude Code pre-approve, deny, or require approval for specific actions. They come with a warning about mods, which you install in Claude Code: don't rely on a permission rule to stop a tool call that a mod makes itself. That case is separate from a mod approving a call that Claude makes, which happens through the `tool.check` event.